`tool()` is the Python Agent SDK function for defining a tool in-process, and a tool made this way never produces the `resourceLinks` key in `UserMessage.tool_use_result`. That key normally lists the `resource_link` blocks returned by a tool on an external MCP server. For an in-process tool, the SDK flattens the `resource_link` blocks to text before the Claude Code CLI sees the result, so the CLI has no link blocks to list.